Greg owns a consultancy's Claude Team organization. He wants Claude to summarize staff email and read Google Drive files, but never to send a message or edit a document. So far he has simply asked everyone not to request those things.

Action restrictions enforce this. On Team and Enterprise plans, Owners can limit which actions a connected service can take across the organization, for example allowing a connector (Claude's link to a service) to read data while preventing writes. The limit applies to everyone using that connector, and individual users can't override it.

Restrictions only narrow access. If Greg later allows document edits in Claude, a consultant still needs edit permission in Google Drive itself, because Claude never grants more than the connected system permits.